**Q: I run long tasks in Claude Code's auto mode. What should I add so I know the code really runs at the end?**

Add a stop hook that runs your project's tests. A stop hook acts once Claude finishes, and it covers the gap that auto mode leaves.

The two divide the work by timing and purpose. Auto mode, Claude Code's hands-off permission mode, uses a separate classifier model to watch what Claude is trying to do as it goes, guarding intent before most actions. That classifier doesn't judge whether code works. The stop hook handles correctness afterward by running the tests and confirming that the code actually runs. Using auto mode and the hook together gives you a check before most actions and another after the work is done.